The Claude Tag guest policy, `guest_policy` in the Claude Tag API, normally applies to everyone in a channel while a Slack guest is in it. Shared channels are an exception. In a channel shared through Slack Connect or across an Enterprise Grid, the policy's guest restrictions can apply even when no guest is present. The API is in beta, with access limited to Claude Enterprise organizations.